Identify your platform before you start any configuration. On Claude Models on Google Cloud (Google managed), use the Google Cloud setup steps for platforms and leave the standard steps aside. On Amazon Bedrock, a dedicated guide takes you through the application and the setup. The standard steps, needed just once, are accepting the terms, connecting the bucket that receives safety data, and creating workspaces. Together they form the organization setup for offering Enterprise Frontier Safeguards (EFS) to your customers, a beta capability.